Having AI agents work across the full sales cycle, so that reps keep their attention on the deals that need them, is the approach that one Claude Marketplace plugin listing says brings go-to-market (GTM) teams more revenue. The teams it has in mind sit anywhere from high-growth startups to the Fortune 500. This claim is made by Spara, whose self-description is "the platform for agent-led growth."